A head of trading support arrives early every day and spends the first stretch piecing together what went wrong overnight from several places. He would like the picture to be ready on a single sheet before trading begins.

Anthropic's guide "The AI Investment Firm" lists briefing the team before market open as one of its main middle-office operations use cases. By the time the desk arrives, Claude has drafted a one-page brief. The guide says the brief covers five things: overnight breaks, fails, margin calls, escalations, and the follow-up for each break. A break is a mismatch found when positions, trades and cash are reconciled.

The brief is a draft, limited to one page and finished before the desk comes in. Because it includes the follow-up for each break, the reader would see every overnight mismatch along with its next step.